**Is there a Claude plugin that bundles a whole set of Canva design tasks, rather than just one?**

Yes. Canva Design Skills - Automations.app is a plugin in the Claude marketplace, made by Automations.app. Its listing describes it as "Twelve independent Canva design workflows for briefs, brand kits, social assets, ads, presentations, templates, accessibility and export." The workflows are named skills, each covering one job. Among them are canva-design-brief for settling audience, objective and deliverables, canva-brand-kit-review for mapping a Brand Kit, canva-ad-creative for ad concepts and canva-accessible-layout for accessibility audits. The listing calls the twelve workflows independent, and it offers an "Add to Claude" button for adding the plugin.